Starting points for Sign in with Claude (beta) are restricted in two ways for apps that wait on the result. A sign-in must not begin where the callback, the redirect that carries the one-time code, can't reach the device that began it, and a chatbot is an example. It also must not begin on a page that works out who a chatbot's or app's user is from something forwardable. A token in the page's URL and a code issued by the chatbot or app are both forwardable in this sense.